**Stress-testing a policy argument or product strategy**

Policy arguments and product strategies are often sequences of steps that sound right but that nobody has pushed on. Any such cause-and-effect chain can be tested in a chat with Claude using the same wording that exposes the assumptions in a nonprofit program's theory of change. Describe the chain, then ask Claude "where are the weak links." That phrasing isn't limited to nonprofit work.